The `save` and `share` tools in KoalaFix handle private notes. A note kept with `save` is visible only to the user who saved it, with one exception: a full export of the organisation includes it. The `share` tool copies one of the user's private notes to the team, and it does so when the user asks. KoalaFix is a shared memory connector for software teams, listed in the Claude marketplace.